**Q: My understanding is that with Claude Tag in Slack, only the admin who set it up can hand Claude a task. Is that right?**

No, delegation isn't limited to admins. Once Claude has been given access to a Slack channel through Claude Tag, anyone in that channel can tag @Claude and delegate a task to it. The person who asked can then get on with other work instead of doing the task themselves. Admins do have a separate role, which covers setup: pairing Claude Tag with the workspace, granting access to tools and setting a monthly spend limit. Anthropic described this arrangement when it announced the Claude Tag beta for Team and Enterprise customers on June 23, 2026.